Signing logic for a Zoom Meeting SDK integration should live somewhere other than the Unreal client. Values kept in local configuration should be regarded as suitable for development only, and secrets should not be committed. That guidance covers a setup whose variables include `ZOOM_SDK_SECRET`, the signing secret meant for the server side. It is the advice of the partner-built Zoom plugin's Unreal Meeting SDK environment variables reference in anthropics/knowledge-work-plugins.